**The `global` default inference geography**

In Claude Models on Google Cloud (Anthropic managed), the default inference geography of every workspace is `global`. The setting is read-only, so an administrator who connects Claude Desktop on 3P (third-party inference) to one of these workspaces cannot change it to a particular region. An organization that has to select a region for inference should deploy with Google Cloud's Agent Platform, formerly Vertex AI, instead.